**How do I know Anthropic got our response?**

*After my tool responds to a Safety Case, what should it check before marking the ticket done on our side?*

Look at the result of the respond request itself. When the beta Safety Cases API returns a 200, the body is the Safety Case in its closed state, and `status.reason.type` is set to `responded`. That confirms that Anthropic has received your response, so it's a sound signal for closing your ticket. If your tool never saw the result, say because the connection dropped, it can send the identical response again. A repeat of the same response returns 200 and changes nothing.